The event filter in the webhook example of the Zoom plugin for Claude (anthropics/knowledge-work-plugins) is labelled CRITICAL in its code comment. It reads the meeting ID from the event as `String(payload.object.id)` and looks it up in `trackedMeetings`, the set of meetings the server follows. An event for any other meeting is logged as ignored and goes unprocessed, yet the handler still replies with HTTP 200.

```javascript
const { event, payload } = req.body;
const meetingId = String(payload.object.id);

// CRITICAL: Filter events - only process tracked meetings
if (!trackedMeetings.has(meetingId)) {
  console.log(`⏭️  Ignoring event for untracked meeting ${meetingId}`);
  return res.status(200).send();
}
```